**Showing announcements when Claude Code starts**

Displaying announcements at the moment Claude Code starts up became configurable on November 4, 2025. A company that wants its developers to see a notice at launch can use the setting made for this. It arrived in Claude Code version 2.0.32, alongside the restoration of output styles, and it is called `companyAnnouncements`.